Go LSP (gopls) supports three ways of organizing Go code: Go modules, multi-module workspaces and GOPATH modes. The plugin, available in the Claude plugin marketplace, integrates the official Go language server, gopls, into Claude Code, and its listing names each of these three setups as supported.